Headquarters at a sporting goods conglomerate wants one inventory of every team across its brands, each of which is a Claude Enterprise (claude.ai) organization under a shared parent. The developer borrowed the cycling brand's key, and the inventory came out shorter than headquarters expected.

The key decides which groups the Admin API exposes. A key for one organization can hold the group scopes, `read:rbac_groups` and `write:rbac_groups`, and it reaches the groups available to that organization. A key that works across all organizations reaches every group.

For the company-wide inventory, the developer calls `GET /v1/organizations/rbac_groups` with an Enterprise Admin API key that works across all organizations and has `read:rbac_groups`. The cycling brand's own key remains suitable for a tool concerned only with the groups available to that brand, adding `write:rbac_groups` if the tool makes group `POST` or `DELETE` requests.